**Why older native Claude Code versions disappear**

Older versions of a native Claude Code install can vanish without anyone removing them by hand. Automatic cleanup spares the two newest versions, the launcher's target version, and versions in use by sessions on that same machine. Sessions on other machines are not counted, so on shared storage one of them can have its binary deleted. Using a custom launcher changes this: all installed versions stay, and you handle removal yourself. The native installer does this pruning in `~/.local/share/claude/versions/`.